**Where should my production service get the agent ID for Claude Managed Agents? Parsing `claude-lock.json` at startup seems easiest.**

Copy the IDs out once instead, so the running app doesn't depend on the lockfile. After `ant apply`, the lockfile has entries keyed by the path that the plan printed:

```text
resources["./agents/<name>.md"].id
```

Put the agent and environment IDs, plus the deployment ID for a scheduled agent, into the app's own config or environment variables.

The lockfile still matters for setup. Keep `claude-lock.json` beside the definition files and commit both if you are in a repository. Without it, the next `ant apply` creates duplicate resources.